**Who sets the reachable hosts for Code session shell commands**

In Claude Desktop, the list of hosts available to shell commands in Code sessions comes from one of two places, depending on the MDM profile. If the profile leaves the local configuration in place, the user enters hosts under **Capabilities > Allowed egress hosts** in the in-app configuration window. If the profile carries the organization's entire configuration, connection included, the administrator names the hosts in the profile with the `allowedEgressHosts` key.